**The `tools` array of Create Agent**

`tools` is the optional array that lists the tool configurations available to a Managed Agents agent created through the Claude API's `POST /v1/agents` endpoint (beta, with `managed-agents-2026-04-01` in the `anthropic-beta` header). Each element is one of three kinds: the built-in agent toolset, an MCP toolset, or a custom tool. The maximum is 256 tools, counted across all toolsets together rather than per toolset.

```json
{
  "tools": [
    {"type": "agent_toolset_20260401"}
  ]
}
```